A supervisor at a dental clinic network asks her IT contractor for three things: a view of waiting messages across the whole account, a way to clear messages from one location's box, and a way to remove a single message left by mistake.

The Zoom Contact Center API, as inventoried by the Zoom plugin in Anthropic's knowledge-work-plugins repository, handles inbox messages at exactly those three levels:

```
GET    /contact_center/inboxes/messages                        listInboxesMessages
DELETE /contact_center/inboxes/messages                        inboxesMessagesDelete
GET    /contact_center/inboxes/{inboxId}/messages              listInboxMessages
DELETE /contact_center/inboxes/{inboxId}/messages              inboxMessagesDelete
DELETE /contact_center/inboxes/{inboxId}/messages/{messageId}  inboxMessageDelete
```

The contractor uses the first path for the account view, the per-inbox DELETE for one location, and the path ending in `{messageId}` for the stray message. The delete operation IDs differ only in their plurals, so he copies them exactly.